A UX researcher already has the clickable persona explorer that Claude built from her team's customer data. Her executives, though, read on planes and between meetings, and they will not click through journey stages to find the conclusions. In the same conversation, Claude can turn the interactive artifact's analysis into a written narrative report that leadership reads on their own time, with findings and implications stated plainly. She sends:

```
Create a written report from your analysis that I can share with our executive team. Include the behavioral segments you found, what each segment needs, journey friction points, and specific recommendations for our product roadmap.
```

Nobody on the executive team has to explore the artifact, because the report covers segments, needs, friction points and roadmap recommendations directly.